**Replacing a home-made spending watchdog**

A startup sells automated data cleanup for spreadsheets and gives each customer job a fixed allowance. Its engineer wrote a timer that checks usage every so often and interrupts the agent once the number looks too high.

Claude Managed Agents has a built-in mechanism for this: a session created with a budget. The platform performs the check itself, before every model request. It compares the consumed list cost with the cap, and if the cap has been reached, it pauses the thread. Setting a budget is the recommended way to enforce a limit, in place of polling and interrupting. The amount is in cents, so "500" means $5.

Hitting the cap does not terminate the session. It goes idle with `stop_reason: budget_reached`, and the cleanup job can continue once the budget is raised above the consumed cost or removed.